**`break` inside `ClaudeSDKClient` message loops (Python Agent SDK)**

A `break` statement is the wrong way to leave a loop over messages from the Python Agent SDK's `ClaudeSDKClient`, such as an `async for` over `receive_response()`. Exiting early like this can cause asyncio cleanup issues. Either let the iteration finish naturally, or set a flag once the wanted message has appeared and keep looping.

```python
import asyncio
from claude_agent_sdk import ClaudeSDKClient, AssistantMessage


async def main():
    async with ClaudeSDKClient() as client:
        await client.query("Hello Claude")
        found = False
        async for message in client.receive_response():
            if not found and isinstance(message, AssistantMessage):
                print(message)
                found = True


asyncio.run(main())
```